To start Claude Code inside filesystem and network boundaries you configured, first put your settings file in place, then go to the project directory and run:

```bash
srt claude
```

The same command name also wraps standalone MCP servers or other helper processes. It comes from a global npm install, whose prefix must lie outside all paths the sandbox is allowed to write:

```bash
npm install -g @anthropic-ai/sandbox-runtime
```

That package is the sandbox runtime, a beta research preview.